Set Plugin Installation Setting is an endpoint of the Claude Plugins API, called as `POST /v1/organizations/plugins/{plugin_id}/installation_settings/{target}`. It sets or changes the installation setting of a Plugin that the organization owns. The write applies either to the whole organization or to a single RBAC Group, depending on the `target` in the path. The Plugins API is available only to Claude Enterprise organizations, and it excludes Claude Platform (Claude Console) organizations and organizations with HIPAA readiness enabled.